# Reference: what Inference hooks write to the Activity Feed

Inference hooks, a Claude Enterprise feature, hold prompts, tool calls and (in beta) uploaded files for an allow or deny verdict from the organization's AI security server. Their audit trail is the organization's Activity Feed.

**Recorded**

- Configuration changes.
- Denials, with identifiers for joining each one to the matching record in your own system.
- Trips of the circuit breaker, which stops enforcement after sustained server failures.
- Requests that proceeded uninspected because no verdict could be obtained, but only while **Enforce verdicts** is on and **Mode** is **Allow the request**.
- Denied files, and files that proceeded for lack of a verdict. These records state that a file was involved and contain no other file data.

An uninspected-request record gives one of three reasons:

| Reason | Meaning |
| --- | --- |
| `endpoint_timeout` | The call to your server timed out |
| `endpoint_error` | Any other problem calling your server |
| `internal_error` | A failure on Anthropic's side |

**Not recorded**

- Individual failed requests under **Block the request** or **Shadow mode**.
- Any per-request Inference hooks activity while the breaker is tripped. The trip activity is the feed's record of that window.
- The breaker's automatic recovery, in any mode.
- A file refused for its size.
- A file refused with no verdict.
- A file that proceeds because Anthropic can't read whether the organization may use Inference hooks.